**Q: Can I give a skill on my MCP server a name that differs from its folder? I'd like the folder to be `review-v2` and the skill to be `code-review`.**

You can't. Under the MCP Skills extension (`io.modelcontextprotocol/skills`), a `SKILL.md` file MUST begin with YAML frontmatter containing `name` and `description`, and the final segment of its parent directory's path MUST match `name`. A skill named `code-review` therefore needs a parent directory whose last segment is `code-review`, as in `skill://code-review/SKILL.md`, which starts like this:

```markdown
---
name: code-review
description: Review code using the team's checklist.
---
```

To comply, either rename the directory to `code-review` or set `name` to `review-v2`.